A developer named Tomasz has four support prompts scattered through an `if`/`elif` block that matches keywords, and it grows with every odd ticket. He wants one tidy place for the prompts.

The routing example in the Claude Cookbook recipe "Basic workflows" (December 19, 2024) keeps them in a Python dictionary named `support_routes`. Its four lowercase keys, "billing", "technical", "account" and "product", map to prompt strings. The recipe's `route(input: str, routes: dict[str, str]) -> str` function asks an LLM to choose a key, lowercases the choice, and answers with the matching prompt. Each ticket is handled inside a loop (prompts and tickets shortened here):

```python
support_routes = {
    "billing": "You are a billing support specialist. ...",
    "technical": "You are a technical support engineer. ...",
    "account": "You are an account security specialist. ...",
    "product": "You are a product specialist. ...",
}

for i, ticket in enumerate(tickets, 1):
    response = route(ticket, support_routes)
    print(response)
```

Here `tickets` is a list of ticket strings. The recipe is sample code, not production code.